**Q: I left `transcripts_storage` on `internal` when creating a Claude API Workspace, thinking transcript copies would be made somewhere internal. Where do they go?**

With `internal`, no copies are made. In Create Workspace (`POST /v1/organizations/workspaces`, beta organization API), `inference_data_privacy.transcripts_storage` sets where copies of the Workspace's transcripts and its cases go. Cases are Anthropic's safety findings about those transcripts. The default, `internal`, means no External Storage. To receive copies, choose `external`, which sends them, once the attach takes effect, to the External Storage that `external_storage_id` names.

```json
{
  "name": "Transcript copies",
  "inference_data_privacy": {
    "transcripts_storage": {
      "type": "external",
      "external_storage_id": "estrg_..."
    }
  }
}
```

This field cannot be null, and `inference_data_privacy` requires `efs-2026-10-01` in the `anthropic-beta` header.